Forecasting next quarter's tooling costs, Grace multiplies the number of bot-opened updates by the per-update ceiling and calls it done. Her estimate leaves out a few things.

PR Steward, the Claude feature that pushes fixes to pull requests, applies more than the spending limit on each listed bot's pull request. The repository's spend cap, changed in its **Edit** dialog on the **Claude Ship** page, applies too, as do the organization's limits. Each PR Steward session starts with the spend cap or what's left of the pull request's limit, whichever is lower. If $4 of a $10 limit remains and the cap is higher than that, the session starts with $4.

There is also a separate cost. Where Code Review runs after every push, a push from PR Steward can start a review, and that review has its own cost.